# How to Redact a Memory Version with curl on the Claude API

A memory version is one entry in the change history of a memory held in a Claude API memory store. These steps redact one version through the beta endpoint `POST /v1/memory_stores/{memory_store_id}/memory_versions/{memory_version_id}/redact`.

**1. Collect two IDs.** Both are strings, and both go in the URL path. `memory_store_id` identifies the memory store that holds the version and has the form `memstore_...`. `memory_version_id` identifies the version to redact and has the form `memver_...`. Put them in the shell variables `MEMORY_STORE_ID` and `MEMORY_VERSION_ID`.

**2. Choose the headers.** The endpoint accepts three optional headers: `anthropic-version`, which is a string; `anthropic-beta`, which is an array of AnthropicBeta values; and `anthropic-workspace-id`, which is a string. The request below sets the first to `2026-10-21` and the second to `agent-memory-2026-07-22`, and it leaves out the third.

**3. Send the POST.** The request carries no body, so it declares `Content-Length: 0`. The API key goes in the `Authorization` header as a bearer token.

```bash
curl https://api.anthropic.com/v1/memory_stores/$MEMORY_STORE_ID/memory_versions/$MEMORY_VERSION_ID/redact \
    -X POST \
    -H 'Content-Length: 0' \
    -H 'anthropic-version: 2026-10-21' \
    -H 'anthropic-beta: agent-memory-2026-07-22' \
    -H "Authorization: Bearer $ANTHROPIC_API_KEY"
```

**4. Confirm the state.** Versions are represented as `BetaManagedAgentsMemoryVersion` objects. To learn whether a given version was redacted, read the object's `redacted_at` field.